**Q: Every example I see for MCP Multi Round-Trip Requests is an elicitation inside a tool call. Does that mean it doesn't cover sampling, or prompts and resources?**

The examples are stand-ins, not limits. SEP-2322, the Model Context Protocol proposal created on 2026-02-03, is intended as a generic mechanism for handling any server-initiated request in the context of any client-initiated request. It uses tool calls as a proxy for client-initiated requests, and the discussion applies equally to, for example, resource or prompt requests. Elicitation likewise stands in for server-initiated requests, so the discussion applies equally to, for example, sampling requests. One caveat applies: the same proposal also specifies the subset of client requests on which a server can send a server-initiated request.